**Custom connector for a bearer-token secret reference**

A custom connector in a Claude Tag bundle is where claude.ai saves a secret reference, a credential whose value stays with the self-hosted Agent Proxy. To add one for a bearer token:

1. Go to **Organization settings > Claude Tag** and open a bundle that applies to your runners' sessions.
2. Under **What's in it**, click **Add**, choose **Connector**, and select **Custom connector**.
3. Set **Credential type** to **Bearer**.
4. Make sure the **Use secret references from your self-hosted agent proxy** checkbox is selected.